Tidying the renewal code of a landscaping-plan assistant, a developer wants to move the general "request was refused" branch above a narrower check, since both deal with error responses.

The order matters in Anthropic's Python refresh sample for Linked billing (Claude Platform OAuth, in beta). Before sending, the sample saves `held`, a copy of the tokens marked on hold. The general branch removes that hold, so `invalid_grant` is checked ahead of it:

```python
if error_body(response).get("error") == "invalid_grant":
    save_tokens(connection_id, replace(held, hold_reason="invalid_grant"))
    raise hold_error(connection_id, "The refresh returned invalid_grant.")
if response.status_code != 200:
    # A refusal that keeps the refresh token, so take the hold off.
    save_tokens(connection_id, tokens)
    response.raise_for_status()
```

`invalid_grant` means that the token can't be used now and that you stop sending it. In this order it never lifts the hold, the reason is recorded, and `RefreshOnHoldError` is raised. With the branches swapped, the next scheduled run would send the token again.